A contractor who built a nightly inventory-reconciliation agent for a hardware retailer finishes his engagement. The retailer removes his IAM role on the Google Cloud project, yet the agent's long session keeps working and the scheduled job runs again that night.

This is how Managed Agents behaves on Claude Models on Google Cloud (Anthropic managed), the Anthropic-operated Claude API reached through a Google Cloud project. Managed Agents works there through the platform's SDK client, such as the beta `AnthropicGoogleCloud` client in Python. Access is checked when a session or deployment is created, not while it runs. Revoking an identity's access therefore stops neither a running session nor a deployment, the resource behind the scheduled runs.

The retailer's offboarding needs explicit stop steps. The session gets a `user.interrupt` event sent by itself, and once it is `idle` it can be archived or deleted. The deployment is paused or archived.